Two groups of calls might still need the client after it reconnects to a Claude Managed Agents session with async tools, a beta feature. One group is all custom tool calls. The other is any call marked `ask`. Duplicates have to be merged, since a subagent's call also appears in the primary thread's list. The `ask` value is found in `evaluated_permission`, which C# and Go name `EvaluatedPermission` and Java and PHP name `evaluatedPermission`.